Claude users located in Florida, New York or Rhode Island were excluded from a referral sweepstakes that the rest of the United States could enter. Fifteen other countries and regions qualified: the United Kingdom, Ireland, France, Germany, Austria, Switzerland, Latvia, Serbia, Japan, South Korea, New Zealand, South Africa, Argentina, Barbados and Bermuda. Only existing Free, Pro or Max plan users aged 18 or older in those places could take part. The sweepstakes was the Claude 4 Invite Contest, whose prize was four months of the Max plan.